A team running a Java code-review bot moves it from Claude Opus 5 to Claude Opus 5.6. Their requests never said how deeply the model should reason, and they want to keep asking for the same level as before.

The setting that matters is effort, which controls thinking depth on Claude Opus 5.6, Claude Sonnet 5.6 and Claude Opus 5.5, where thinking is always on. These three models default to `medium`, whereas Claude Opus 5 defaults to `high`. A request that names no effort therefore drops from `high` to `medium` in this migration. In the Claude Java SDK the team sets it explicitly inside `OutputConfig`:

```java
MessageCreateParams params = MessageCreateParams.builder()
    .model("claude-opus-5-6")
    .maxTokens(16000L)
    .outputConfig(OutputConfig.builder()
        .effort(OutputConfig.Effort.HIGH)
        .build())
    .addUserMessage("Review this method for bugs: int add(int a, int b) { return a - b; }")
    .build();
```